**The NVIDIA OpenShell sandbox example**

The NVIDIA OpenShell sandbox example sits in the `anthropics/claude-quickstarts` GitHub repository, under `managed-agents/self-hosted-sandboxes/openshell`. It uses a spawn script, which is a script that launches one sandbox per session, and it shows how to keep a self-hosted Claude Managed Agents (beta) sandbox from sending data out through the Claude API. The approach has two parts. A proxy placed outside each sandbox forwards that session's API calls and no others, and all remaining routes to the API are blocked.